**Why a certain model leads the discovered list in Claude Desktop on 3P**

Suppose an administrator of Claude Desktop on third-party (3P) sets neither `inferenceModels` nor a default model, and model discovery supplies the picker. On the Claude API, Claude Platform on AWS, and Claude Models on Google Cloud (Anthropic managed), the top entry and default is then determined by Anthropic's model catalog, or by the app's bundled copy where the catalog isn't fetched. The model named there is Claude Code's default model. Devices that the Enterprise Admin Console managed behaved differently before version 19.28495.1: their default was the first model discovered.